**Our desktop automation agent was built on `computer_20251124`. That's still the latest computer use version, right?**

No. `computer_20251124` is the earlier version of Claude's computer use tool, and the version to migrate to is `computer_toolset_20260801`. Anthropic documents migration steps from the first to the second on the Computer Use page of the Claude Platform docs, so follow those steps instead of just swapping the identifier and hoping that it works. The newer version is a toolset whose setup covers configs, member tools, batch actions and a `toolset_name` on results. Compare your existing request and result-handling code against those four items as you work through the migration.